# Worked Example: An AI Sector Recap with the S&P Global funding-digest Skill

Suppose an analyst types, "Weekly funding recap for AI." That wording matches a trigger pattern of funding-digest, a skill in the partner-built S&P Global plugin in Anthropic's anthropics/financial-services repository. Phrases such as "deal flow digest" or "capital markets update", or any periodic briefing request about deals, raises or rounds, would start it too. The watchlist in this example includes DeepMind and Together AI.

**DeepMind.** The skill names DeepMind, under Alphabet, as a company that returns zero funding rounds. Rule 2 says capital events for divisions and wholly-owned subsidiaries are tracked at the parent level, so DeepMind is skipped for funding queries. Such companies are recognized by the status `"Operating Subsidiary"` or by a warning flag in `references/sector-seeds.md`.

**Together AI.** Assume `get_rounds_of_funding_from_identifiers` comes back empty for a company expected to have data. Rule 1 forbids trusting that result without a fallback. The first retry uses the legal entity name or the `company_id`. Brand names usually work, but Together AI is a known mismatch whose legal name is "Together Computer, Inc." The skill gives two more: Character.ai is "Character Technologies, Inc." and Runway ML is "Runway AI, Inc."

If the upfront identifier check (Rule 0) was skipped, the second step is to confirm that the company exists in S&P:

```
get_info_from_identifiers(identifiers=["Company"])
```

An empty answer here as well suggests the company may be too early-stage or not yet indexed.

**The finished slide.** The PowerPoint must end with a prominent yellow banner at the bottom that reads "Analysis is AI-generated — please confirm all outputs". Without that footer the skill considers the report incomplete.